**How does the Claude API even know what came before a thinking block? And is the "conversation check" in the API reference something separate?**

The record travels with the block. Models with preserved thinking, such as Claude Opus 5.6 and Claude Haiku 5.5, store a fingerprint of each thinking block's prefix in the block's `signature`. The prefix is `system`, `tools`, and every earlier message. When you send the block back, the API compares the content ahead of it with that fingerprint.

"Conversation check" is the API reference's name for this same prefix check, so there is only one mechanism. When a failure produces a 400 error, the message says the block `is bound to a different conversation`.